An empty panel sliding open after a click on a variant's row is a sign of missing files. In the claude-api skill's full eval report viewer, each non-baseline row of the Summary table has a drawer that should contain a diff and a rationale, and every such row should be clicked during verification. A drawer with nothing in it means that the variant lacks its `change.md` / `change.patch`.